A file frame is what the beta file checks of Inference hooks send to a Claude Enterprise organization's AI security server about a covered upload on claude.ai. It holds the file's metadata and sensitivity labels. The whole file is included only if an Owner turns on **Send file content**. After the verdict, the check keeps no copy of the file or the frame, and its own records contain no file name, label or content. An upload that the check refuses isn't stored.